**Claude in Microsoft Foundry: fast mode release of October 15, 2026**

Claude in Microsoft Foundry is one of the platforms through which Claude models are available. On October 15, 2026, it gained fast mode for Claude Opus 5.5. The release named one model, Claude Opus 5.5, and one hosting condition: the deployment is hosted on Azure. That was the same day fast mode for Claude Opus 5.5 left research preview.